A release engineer shipped a new build of her company's Claude plugin this morning, and colleagues report that it misbehaves. She wants everyone back on last week's build. The Claude API's beta Update Plugin endpoint changes which stored version of an organization-owned Plugin is served to members, and rolling back to an earlier version is one use of it:

```
POST /v1/organizations/plugins/{plugin_id}
```

The call has a lasting effect that she must weigh first: it pins the served version. Once pinned, later uploads through this API are stored but no longer change what members are served. Pinning cannot currently be undone, either through the API or in claude.ai. When her fix is ready, uploading it through the API will store it without putting it in front of members.